**Worked example: an unattended bug fix in Claude Code agent view**

Priya has background sessions in several repositories and wants Claude Code to fix a bug in one of them while she works in another window. She uses agent view, the research-preview screen for background sessions, on v2.1.205.

She opens it for one project only, using the `--cwd` flag that v2.1.141 added to scope the list:

```bash
claude agents --cwd ~/code/my-app
```

At the bottom of the screen is the dispatch input, where new tasks are typed. Priya first enters `/model` there. Version 2.1.172 made that command set a session-scoped dispatch model override. She then describes the bug and dispatches it.

The new row summarizes progress with the session's own one-line report. A colleague on an older build would see something different. Version 2.1.161 showed a `done/total` count for parallel work items and had the peek panel, the quick look at a session from its row, name the longest-running item. Version 2.1.205 swapped the count in the row for the report.

Priya doesn't have to watch the screen. Version 2.1.198 made agent view notify through `preferredNotifChannel` whenever a background session needed input, finished, or failed, and fire the `Notification` hook with the type `agent_needs_input` or `agent_completed`.

Her session isolated its edits in a git worktree, so the finishing behavior from v2.1.198 applies. It commits, pushes its own isolated branch and opens a draft pull request without asking first. The push never goes to `main` or `master`.